**Watching Cowork activity from existing security tools**

An organization that wants to investigate an incident, see patterns in tool and file access, study cost and performance, or add dashboards and alerts for Claude Cowork can do so in its current tooling. Cowork can send structured events, in real time, to the SIEM and observability systems that security and operations staff already use. The feature that provides this on Team and Enterprise plans is OpenTelemetry monitoring, often shortened to OTel.